**A refresh timer that starts too late**

A slide-deck generator waits for designers' feedback and sends background refreshes through the Claude API. Its timer begins when the response finishes. After long generations, the refreshes are unexpectedly expensive.

These are keep-alive requests (replays with `max_tokens: 0`) for the 5-minute prompt cache, which discounts a request's repeated prefix. The 5 minutes count from the request's start. A two-minute generation plus a four-minute wait lands at minute six, after expiry. Once the cache has lapsed, whichever request comes next, keep-alive or real, writes the prefix again at the cache write price.

The corrected schedule:

1. Record when each request starts.
2. Send the first keep-alive within 4 minutes of that time.
3. Repeat every 4 minutes.
4. Stop when the next turn arrives or the session ends.